A market-research team has Claude Sonnet 5 browse forums and competitor sites. An analyst asks whether anything on Anthropic's side reacts when a page contains planted commands, or whether the team's own filters are the only defense.

Two defenses come with the browser use tool (`browser_toolset_20260801` on the Claude API). Anthropic has trained the model to resist prompt injections, which are instructions embedded in content to divert it. On top of that training, classifiers automatically scan what the browser returns, such as page text or screenshots, to flag potential injections.

When the classifiers flag one, they steer the model, Claude Sonnet 5 in this deployment, to check whether the instruction really came from the developer before acting on it. The scanning is automatic for anyone using the tool. The team's own precautions, such as a domain allowlist, remain important alongside it.